**Q: Claude Code on Microsoft Foundry, nothing pinned, default model not available in my account. What do I get?**

One of two outcomes: Claude Code switches to an older model, or the request fails. Don't count on the session continuing.

The situation arises because an unpinned alias such as `opus` or `sonnet` resolves to a built-in default model ID for Microsoft Foundry, and that model may not yet be enabled in a user's account. Pinning lets you choose the model instead of depending on the default. On Foundry a model name is a deployment name, set in the alias's environment variable:

```bash
export ANTHROPIC_DEFAULT_OPUS_MODEL='claude-opus-4-8'
```